Reading yesterday's findings, the developer of a real-estate appraisal tool realizes he is learning about bad behavior only after it occurred. He wants some things made harder up front: certain tool calls, seeing secrets, and contacting unknown sites.

Risk detection in self-hosted Claude Managed Agents has Claude review sessions for what an agent did. It can be used together with other controls that address his list:

- **Permission policies** decide each tool call before it runs.
- **Credential vaults** keep credentials out of the agent's prompt and sandbox.
- The **egress gateway** limits the hosts that sandboxes can reach.

He adds these three and leaves risk detection on. The review still has a job, because an allowed tool call can do harm, as when a support ticket tells an agent to send a customer list to an outside address and permission policies let the call through.